**Preserved thinking: which Claude models have it, and how it is switched on**

Claude can build on reasoning from earlier turns when an application sends the thinking blocks from those turns back in a later request. Preserved thinking is the Claude Platform mechanism that determines which returned blocks the model can use. Usable blocks stay in context and are billed as input.

The feature is limited to nine models: Claude Fable 5.2, Claude Mythos 5.2, Claude Fable 5.1, Claude Mythos 5.1, Claude Opus 5.6, Claude Opus 5.5, Claude Sonnet 5.6, Claude Sonnet 5.5, and Claude Haiku 5.5. Supporting it in general doesn't make a model available with it on every platform, because each platform carries its own subset of the nine.

On a supporting model, preserved thinking is always on. That holds for the Messages API and for Managed Agents alike, so a developer has no step to perform to enable it.

Two platforms offer the full combination of models and APIs. The Claude API and Claude Models on Google Cloud (Anthropic managed) both provide preserved thinking for all nine models, and both provide it through the Messages API as well as Managed Agents.

At the other end, only three models have it wherever you call Claude. Claude Opus 5.5, Claude Sonnet 5.5, and Claude Haiku 5.5 are covered on the Claude API, Amazon Bedrock, Amazon Bedrock (bedrock-runtime), Claude Platform on AWS, the Anthropic-managed and Google-managed Google Cloud offerings, and Microsoft Foundry whether hosted on Anthropic or on Azure. Each of the other six models is absent from at least one of those platforms.